**Can this row still change? A caching guide for Claude usage and cost data by project**

A warehouse that copies rows from the Claude usage and cost endpoints (beta, header `analytics-usage-cost-2026-08-24`) has to decide which stored splits by project to refresh. The decision rests on two properties of the usage: whether it had a project when it happened, and its date.

| Had a project when it occurred? | Date (UTC) | Can it move between projects? |
| --- | --- | --- |
| Yes | Any | No, it remains in that project |
| No | December 15, 2026 or later | No, it remains in the rows with no project |
| No | Before December 15, 2026 | Yes |

The second line also covers what a session consumed before someone added it to a project. From the cutoff onward, the later addition doesn't pull that earlier usage into the project's rows.

The third line is the one that calls for refreshes. Older unassigned usage can be listed under whichever project its session belonged to when the data was last calculated, but only when that project's ID begins with `claude_proj_`. With any other ID, such as the `chan_` ID of an upgraded project, the usage sits in the rows with no project.

The split for a past month can be calculated again. Each time, the older unassigned usage may enter a project for the first time, switch to another project, or go to the rows with no project. Tables keyed by project tag are exposed as well: moved usage carries the tag value that its new project had at the time the usage occurred.

For the cache, treat project and project tag splits for periods before December 15, 2026 as replaceable, and overwrite them on a refresh.